**`Claude Code started without` and the final auto mode step**

`Claude Code started without` is a log message a Claude Code self-hosted runner may print during the last step of the auto mode update; if it appears, follow the advice it gives. That last step is to restart the runner when it's idle and confirm that server-side checks are on. The confirmation won't tell you whether you missed copying connection settings from repositories to the runner. On-demand runners aren't restarted; use a newly started one. Self-hosted environments are in public beta on Team and Enterprise plans.